Giving different Claude Office add-in users different gateway headers, locked features or model lists is a job for the bootstrap endpoint, the customer-hosted HTTPS service that returns per-user JSON. The manifest versions of `inference_headers`, `disabled_features` and `available_models` hold one org-wide value each. For locked features, an extension attribute on Anthropic's Entra app is not an option, since that app doesn't carry `disabled_features`. The bootstrap response expresses that key as a JSON array, unlike the manifest's comma-separated list.